**Q: 404 on `DELETE /v1/organizations/telemetry_destinations/{destination_id}/workspaces/{workspace_id}`. The workspace definitely exists. Why?**

The Claude API's Remove a Telemetry Destination Workspace endpoint answers 404 when the workspace isn't on that destination's workspace list. A workspace can exist in your organization and still be absent from the list, and in that case the call has no entry to remove.

Confirm that the `wrkspc_...` ID in the path is one the destination actually lists, and that the `tdst_...` ID points to the destination you intended. Being archived doesn't block removal, because archived workspaces can be taken off a list too. A destination with no list at all, where `workspaces.type` is `all`, produces a different status, 400.